**Q: Team plan owner here. Where do I upload the clinical trial protocol skill for my organization?**

Open your organization's skills and plugins, select the add button at the top, and upload the skill zip file. That is how an organization owner on a Claude Team or Enterprise plan adds the Clinical Trial Protocol Draft Generation skill. The file to upload is the `clinical-trial-protocol-skill` ZIP, after you have reviewed the sample skill thoroughly and adjusted it to your organization's workflows. Before uploading, search Organization settings for "Skills", click the first result, and confirm that the switches for skills and code execution are both on.